# Questions and answers about relying on the clinical-trial-protocol skill

These answers concern the clinical-trial-protocol skill in the anthropics/healthcare GitHub repository, which directs Claude in drafting protocols for device or drug trials.

**Is a generated protocol approved by anyone?**
No. The skill's disclaimer says that its output does not constitute an official FDA or IRB determination or approval. It is a preliminary protocol based on NIH/FDA guidelines and similar trials.

**Can it stand in for professional advice?**
The disclaimer rules this out. The output is not medical, legal or regulatory advice, it does not substitute for professional biostatistician review or an FDA Pre-Submission meeting, and it guarantees neither regulatory nor clinical success.

**Why does the skill insist on consultation?**
It states that trial protocols are complex and high-stakes and need expertise from multiple disciplines. Before clinical study planning goes forward, it considers input from clinical trial experts, biostatisticians and regulatory affairs specialists essential.

**What must happen before a study proceeds?**
The skill requires biostatistician review with sample size validation, an FDA Pre-Submission meeting, and IRB review and approval. It also requires engaging clinical experts and regulatory consultants, legal review of the protocol and informed consent, review and input from site investigators, and the sponsor's completion of all [TBD] items.

**Is work lost if the user leaves mid-session?**
According to the skill, it is not. Progress is stored in waypoint files in the `waypoints/` directory, and on restart the workflow detects the completed steps and resumes from the next one.